# Decision guide: should this Claude Code variable be `0`?

Several numeric environment variables in Claude Code accept `0`, and the effect differs from one to the next.

| Variable | Needs | Default | Effect of `0` |
|---|---|---|---|
| `CLAUDE_CODE_WEBFETCH_DEADLINE_MS` | v2.1.268+ | `300000` | Removes the limit |
| `CLAUDE_CODE_WEBFETCH_SILENCE_MS` | v2.1.333+ | `30000` on v2.1.336+ | Turns this limit off |
| `CLAUDE_CODE_WEB_SEARCH_REFILLS_PER_HOUR` | v2.1.290+ | `100` interactive terminal, `0` non-interactive | No refill |
| `CLAUDE_CODE_WORKFLOW_PREFIX_STAGGER_MS` | v2.1.229+ | `5000` | Disables the wait |

**Downloads need more than five minutes.** Zero is the right choice for the deadline, which bounds in milliseconds how long the WebFetch tool waits for a page, redirects included, before a deadline error. It must be written in plain digits, or the default stays.

**A server stays quiet for long stretches.** Zero helps only partly. The silence variable is the longest WebFetch waits with no data before failing with a message like `No data for 30s`, yet with `0` or anything above `60000` a timeout after 60 silent seconds remains possible. On v2.1.359 or later, setting a value also lifts a 10-second connection limit.

**A session should search more.** Zero works against you here, as it stops the session's WebSearch limit from refilling. A non-interactive session already has refill off, so give it a positive number of calls per hour. Spellings other than plain digits read as unset.

**Workflow agents should start together.** Zero does that, at the price of the cache benefit. Normally, agents sharing a prompt-cache prefix wait, up to this many milliseconds, for the first one's response to begin, so they can read the cached prefix and avoid processing it uncached. If `DISABLE_PROMPT_CACHING` is set, they never wait anyway.